Windows, buttons and menus have no place in the shell session that an application maintains for Claude's commands. That session is command-line only, so a GUI (graphical user interface) application is not something it supports. A developer planning an automated task for Claude should count on command-line steps, for example `npm install && npm run build`. The restriction is one of the limitations of the bash tool in the Claude API.